**I can't find Federated agent access anywhere in our Claude Tag settings. Am I looking in the wrong place?**

Look under **Claude Tag** in the admin console's left navigation. **Federated agent access** is the page where you connect a gateway, AWS role, Google Cloud identity, or authorization server, so that Claude Tag can prove its identity to your systems with a short-lived signed token instead of a stored credential.

If the entry isn't listed there, your organization's compliance configuration may be the reason. The page is missing for organizations whose compliance configuration excludes federated agent access. For all other organizations, it sits at `claude.ai/admin-settings/claude-tag/federated-cloud-access`.